A Claude Code slash command that runs a long shell command is slower to invoke, so inline bash should stay quick. Speed is one of four concerns for authors who put bash in a command file. The other three are steering clear of destructive operations, planning for the possibility that a command fails, and granting a narrow permission such as `Bash(git:*)` in `allowed-tools` where `Bash(*)` would be broader. This guidance comes from the bash best practices of the command-development skill in the plugin-dev plugin, published in anthropics/claude-plugins-official.